SEP-1034, a Final Model Context Protocol (MCP) proposal from 2025-07-22, gave three reasons for how it added defaults to elicitation schemas, which describe information that tools request from users on demand. It followed the precedent of BooleanSchema instead of creating a new mechanism, reusing the pattern of this existing TypeScript field:

```typescript
default?: boolean
```

It made defaults optional to ensure backward compatibility, and it aimed to keep client implementations simple. A working implementation showed that clients need only about 10 lines of code to display defaults.